**Worked example: from an error to a new submission with the Expo connector**

Suppose a developer has added the Expo connector from the Claude marketplace and wants to fix an error in a mobile app built with Expo. The scenario is illustrative, and each step uses a capability from the connector's listing.

The developer first asks the agent what is going wrong. The connector's observability feature queries errors, metrics, traces, sessions and events with Expo Observe, so the agent starts with the errors and then looks at sessions and traces. Because the same feature reads Sentry issues, the agent checks those too.

Next comes research. The connector can search and read the latest Expo documentation, and the agent looks up the part of Expo that the error involves before the developer changes the code.

Once the fix is written, the agent starts a cloud build. It inspects the build and reads the build logs. Had the developer noticed a mistake at this point, the agent could have cancelled the build.

The developer then asks for a submission to Google Play. One condition applies: submitting to the App Store and Google Play requires an Apple or Google developer account connected on expo.dev. This developer's Google account is already connected there, so the agent submits the app.

Finally, the developer asks for an Expo workflow. The connector's CI/CD (continuous integration and continuous delivery) feature lets the agent create the workflow, validate it and run it, and afterwards monitor the workflow and its job logs.